**Q: A supplier billed me for one line I don't agree with, and I want to pay the rest. What does the ap-processor skill do with a partial payment?**

Paying part of a bill is called a short pay, and the ap-processor skill in Anthropic's Small Business plugin gives Claude steps for it. Claude is told to record the amount being paid and the amount held. It is also told to draft a note to the vendor explaining the short pay, with the invoice number and the specific line.

Before writing that note, Claude must read the shared voice profile at `../../../shared/voice-profile.md`. The finished note is then held for approval. The skill also tells Claude to keep the disputed balance visible in aging.